Two drugs tested in separate trials may differ in patient population, prior therapy, how the endpoint was defined and how long follow-up ran. A competitive map citing such results is required to disclose that the trials were separate, point out whichever of these differences matter and refrain from ranking the drugs. Claiming that one outperforms the other needs a head-to-head trial. This rule sits under "Comparing across trials" in the synthesis phase of asset-comps, a workflow in the `anthropics/life-sciences` GitHub repository.